**Migration note: from a developer's Git habits to an agent session**

Teams that hand repository tasks to self-hosted Claude Managed Agents often start from the way a developer works on a laptop. Several habits change.

| Developer habit | In a self-hosted Claude Managed Agents session |
|---|---|
| Clone by hand | The session can start with the repository already cloned in its sandbox |
| Clone over SSH | SSH isn't available; the repository is attached by its HTTPS URL |
| Keep credentials on the machine | The access token never enters the sandbox |
| Use any remote | Only Git hosts that you allowed can be used |
| Tag a release, delete a merged branch | Agents can't push tags or delete branches |
| Pull large files with Git LFS | Git LFS isn't available |

The credential row works because the self-hosted server sits between the sandbox and the Git host. It relays the traffic and adds your token as requests pass through.

To attach a repository, include a `github_repository` resource when you create the session, with the HTTPS URL and an access token. The name mentions GitHub, yet the same resource type serves every allowed Git host. The requests described under "Accessing GitHub", token rotation included, work against your own server. Before attaching, find out who can commit: each of those people can instruct the agent through the skills in the repository's `.claude/skills` directory.

Tasks that migrate well are code review, answering questions about the code, and changes delivered on a branch for the team to review. Files kept outside any repository take a different route, which is moving data in and out of the session. Compare each candidate repository with the Git settings and limits first.